# Artifacts in Claude: Definition, Storage and Scope

An artifact is an output that a person makes with Claude, such as a document, a deck, a design, a dashboard or a prototype. It takes shape in a dedicated window next to the conversation, so the person sees the real thing and does not have to dig a long block of text or code out of the chat. Claude makes one when a request calls for something that stands on its own, meaning work to be edited, reused or shared and not merely read once. The instruction "Create this as an artifact" makes sure that Claude does so.

Where the artifact lives afterward depends on the plan. Paid plans save everything in the Artifacts tab, independent of the conversation that produced it, and the person can return there later to keep editing or to share the work. On the Free plan, the artifact remains with its original conversation.

Free users can still make artifacts. Dashboards, trackers, flowcharts, interactive pages and working code are built as artifacts directly in the conversation on every plan. None of them requires Claude Design, Claude Slides or Claude Docs, the dedicated paid-plan experiences for visual work, presentations and living documents.

Artifacts should not be confused with Claude's file creation. File creation produces a Word document, Excel spreadsheet, PowerPoint presentation or PDF, which the person downloads and opens in another app. An artifact opens and updates inside Claude and is shared by link.